**Q: I only get 20 deployment runs back, and sending `page=2` doesn't give me the next batch. How does paging work here?**

`page` is not a page number. On `GET /v1/deployment_runs` (Claude API, Managed Agents beta), it takes an opaque cursor: the `next_page` value from the previous response, passed back as is. Invalid or expired cursors return 400.

The 20 comes from `limit`, which sets the maximum results per page. It defaults to 20 and can go up to 1000. To read everything, repeat the request with each new cursor and stop when `next_page` is null, which signals that no more results remain.

```bash
curl -G https://api.anthropic.com/v1/deployment_runs \
    --data-urlencode 'limit=1000' \
    --data-urlencode "page=$NEXT_PAGE" \
    -H 'anthropic-version: 2026-10-21' \
    -H 'anthropic-beta: managed-agents-2026-04-01' \
    -H "Authorization: Bearer $ANTHROPIC_API_KEY"
```